# Spot the errors: a setup script for self-hosted Claude Managed Agents

The script below tries to start the Docker Compose development stack for self-hosted Claude Managed Agents. `<archive>` is the release archive's name without `.tar.gz`. Find four departures from the correct procedure.

```bash
umask 077
tar -xzf <archive>.tar.gz && cd <archive>/compose
(umask 077; set -C; cat > .env) <<EOF
CMA_PG_PASSWORD=$(openssl rand -hex 32)
ANTHROPIC_API_KEY=sk-ant-...
CMA_SERVER__API_KEY=$(openssl rand -hex 32)
CMA_STORE__CREDENTIALS_ENCRYPTION_KEY=$(openssl rand -hex 32)
EOF
docker-compose up --build -d
curl -s http://127.0.0.1:8400/cma-server/readyz
```

The order of the four stages is right: extract, write `.env`, start the containers, check readiness. The `sk-ant-...` placeholder is also expected, and gets replaced with a Claude API key in an editor before the containers start.

**Answers**

1. *Line 1.* Extracting under a umask stricter than `022` costs the binaries their execute permission for other users, so the server container can't start them. Set `022` and extract again.
2. *A missing line.* `CMA_PG_USER=cma_server` names the database role that goes with `CMA_PG_PASSWORD`. The stack won't start when it is absent.
3. *The encryption key.* `CMA_STORE__CREDENTIALS_ENCRYPTION_KEY` encrypts the server's stored secrets and is generated with `openssl rand -base64 32`. The `-hex 32` form belongs to the database password and the server API key.
4. *The Compose command.* The stack needs the latest Docker Engine with the Compose plugin, so the line reads `docker compose up --build -d`. The hyphenated `docker-compose` is the older tool.

The corrected script also assumes `openssl` on the Docker machine (the `ant` CLI is needed there too) and network access, because the first build pulls from Docker Hub, the Alpine package repositories and GitHub releases.